Referring to a previously uploaded file by `file_id` in a Messages API request works with all models on Microsoft Foundry (hosted on Anthropic). The Messages API is the only API listed for this feature there, and Managed Agents has no entry. The feature is the Files API, whose Managed Agents pairing is listed for the Claude API, Claude Platform on AWS and Claude Models on Google Cloud (Anthropic managed).